Ten messages into a session, Claude still has none of the tools from the inventory server that Aisha added. She administers a Claude Code self-hosted environment (public beta on Team and Enterprise plans) and has been lengthening startup timeouts without effect.

A slow MCP (Model Context Protocol) server that misses a wait lacks its tools when the first turn starts, and they arrive later by themselves. When tools stay missing on later turns too, Aisha should check whether the server reached the session at all. She starts a session on the environment and asks Claude to list its MCP tools. She also confirms that the server was added with `--scope user`, and that the runner, the process executing sessions, was restarted, since it reads host config once at startup. The runner logs a startup warning and drops any entry whose `type` it doesn't recognize.